**Q: Every PM on my team groups feedback differently, so roadmap review is a pile of mismatched documents. I've tuned `/synthesize-research` in Claude Cowork for my own area. Can that help the others?**

Yes, share it with your teammates. Once customized, `/synthesize-research`, the Product Management plugin's skill for synthesizing user research, carries your severity scale, your standing sources, and your brief format. With the shared version, every product manager on the team clusters feedback the same way. Roadmap review then reads one consistent Voice of Customer page, no matter whose area it covers.